Two engineers at a weather-alert service each prepare a change to the networks allowed to reach Claude on the same afternoon. Both read the list at 2 p.m. The first saves her edit, and the second gets a 409 when he sends his.

The 409 comes from the version check in the Claude Admin API's IP allowlist endpoints (beta). Each `POST /v1/organizations/ip_allowlist` carries the `ip_ranges_version` from a read, a string that identifies the list as it stood. When that version no longer matches the stored list and the request would change the list, the API returns 409 and saves nothing. The first engineer's edit stays intact.

To finish, the second engineer reads the list again with `GET /v1/organizations/ip_allowlist`, applies his change to those fresh ranges, and sends the result with the version from the new read.